# Worked Example: A Disputed Rule in KoalaFix

This example follows two imagined developers, Ana and Ben, whose team uses KoalaFix, the Claude marketplace connector that provides one shared memory across a team's AI tools.

Ana starts by claiming a task with the `work` tool, which also lets her see overlapping work. Agents connected to KoalaFix can see who is working on what, so Ben's agent can tell that the task is hers.

During the task, Ana uses `remember` to record a team rule about branch naming under a name. If the value changes later, the earlier values stay in its history. Ben then saves a different value for the same rule. KoalaFix lets the one with more standing win such a conflict. Here the two are tied, so a dispute opens, and a person has to settle it.

Ben calls `open`, the tool that lists what is waiting on him or the team, who owns each item and how it closes. To end the dispute, a person uses `settle`, which resolves disagreements. The same tool can retire a note, dismiss an item, undo, or erase a note for good.

Some time later, Ana checks the rule again and uses `verify` to mark that its source still holds. Had the rule changed, `verify` would have recorded the new value. Facts in KoalaFix show who checked them and when, so teammates can see her check. She then returns to `work`, where she can finish the task or hand it to Ben.